**How do I keep Claude Desktop on Bedrock to `eu.` inference profiles only, sub-agents included?**

Set `inferenceModels` to Amazon Bedrock inference-profile IDs with the `eu.` prefix and nothing else. In Claude Desktop on 3P with Amazon Bedrock, this limits the models that both sessions and sub-agents run on to that prefix. A sub-agent then uses a listed ID or the session's own model. The same method works for another prefix, such as `us.`.

Do this even with a bearer token or credential helper, where the list is optional. Without a list, the model picker can offer `global.` profiles, a new session can start on one, and a sub-agent that asks for a tier alias such as `opus` can change prefix.